**Growing, commenting on, or deleting a table in Claude Docs**

A new row appears at the end of a Claude Docs table when you press Tab in the final cell, and undo (Cmd+Z on Mac, Ctrl+Z on Windows) takes it away if it wasn't wanted. Deleting the whole table, reacting to it, or leaving a comment on it goes through a menu instead. Place the cursor in a cell, make sure nothing is selected, and press Cmd+F6 (Ctrl+F6 on Windows). Focus moves to the table's "More actions" button, whose menu opens with Return, the key Windows labels Enter.